**`tool_result` content is deducted like any new input**

`tool_result` blocks come from your client, but their tokens still reduce a Claude task budget, the advisory allowance set with `task_budget` in `output_config` (Claude API beta, `task-budgets-2026-03-13`). What matters is that the content is new to Claude. Anthropic's security-audit example has two such blocks: 2,800 tokens of `npm audit` output and 1,200 tokens of grep output. Both were deducted on the request that first carried them, for 4,000 of the 19,000 tokens that the example turn spent.